Three situations involving your organization can block an Admin API request to register a Google Cloud External Storage, the bucket record for customer-owned storage in Enterprise Frontier Safeguards (beta). Missing approval from Anthropic produces `grant_required`. When Anthropic doesn't offer the feature to your organization, the code is `organization_not_eligible`, and its `message` either explains why or asks you to reach your Anthropic account team. If Google Cloud Storage is unavailable as a provider for you, the account team is whom to contact, and the code is `provider_not_allowed`. Each appears in `error.details.error_code`.